# Lecture notes: following ten tool calls down two paths

Take one task, reading the monthly totals of ten regional stores, and trace it through the Claude API in two ways.

**Path A, direct calls.** Claude requests a tool, the result enters its context, and the model runs again. Every result is read as tokens.

**Path B, programmatic tool calling.** With the code execution tool at version `code_execution_20260120` or later, Claude writes one script for the code execution container:

```python
totals = {}
for region in regions:  # ten regions
    row = json.loads(await get_region_total({"region": region}))
    totals[region] = row["revenue"]
print(max(totals, key=totals.get))
```

Three things make Path B cheaper in tokens. The ten results go to the script and stay out of Claude's context, which receives only the printed output. The comparison of totals happens in Python, so it spends no model tokens, and the same holds for any filtering or aggregation. Ten calls inside a single execution also carry less overhead than ten separate model turns. As a rough guide, ten direct calls use about 10 times the tokens of ten programmatic calls that return a summary.

Two costs do not shrink. First, rate limits: the loop above makes ten tool calls, each counted individually under the limits that govern regular tool calls. Second, Path B pays a small fixed overhead for container startup and script generation. At ten regions the large savings on tool-result tokens and round trips are what that overhead buys. Cut the task to one or two calls with small responses, especially on the first turn of a conversation, and the overhead can exceed what is saved.